`appCapabilities.availableDisplayModes` is the field in which an MCP App, an interactive interface that appears within Claude's conversation, lists the display modes it can handle. The app sends this list as part of `ui/initialize`, and the host answers with the modes that it supports in turn. Claude offers two modes: `inline` and `fullscreen`. A separate request, `ui/request-display-mode`, lets the app ask the host to switch it from one mode to another.